`g_main_loop_run()` is the function that an application built on the Zoom Video SDK for Linux must use to run a GLib main loop, according to the video-sdk/linux skill in the partner-built Zoom plugin (`anthropics/knowledge-work-plugins`). The skill records this as a key learning titled "GLib Main Loop Required". Its reason is that while/sleep loops do not dispatch SDK events. For more on this requirement, the skill refers readers to `troubleshooting/common-issues.md`.